**Q: Our identity provider isn't AWS, Google Cloud, or Kubernetes. Can it still vouch for our back end when we use signing in with Claude?**

It can if it's an OpenID Connect (OIDC) provider that lets you set the JWT's audience. Such a provider works as a federation issuer.

Its job is to issue your back end a client assertion, a short-lived JWT that proves a request to `auth.claude.com` comes from your app. On the app's **Client authentication** tab in the Claude Console, select the issuer under **Identity provider**. To add one that isn't listed, click **Register a new issuer**, fill it in, and click **Register**. This method is for confidential clients, and signing in with Claude is in beta.